Two teammates sit down to connect Claude Code to their company's AI proxy. Ingrid works in Zsh and Samir works in PowerShell, and both hold the same URL and a bearer token.

The proxy is an LLM gateway, which stands between Claude Code and the model provider. Pointing Claude Code at it takes two environment variables. In Bash or Zsh, Ingrid runs:

```bash
export ANTHROPIC_BASE_URL=https://llm-gateway.example.com
export ANTHROPIC_AUTH_TOKEN=sk-gateway-key
```

Samir's PowerShell equivalent is:

```powershell
$env:ANTHROPIC_BASE_URL = "https://llm-gateway.example.com"
$env:ANTHROPIC_AUTH_TOKEN = "sk-gateway-key"
```

Both replace the example URL and token with the values from their gateway team. Had the team described the credential as an API key, they would swap `ANTHROPIC_AUTH_TOKEN` for `ANTHROPIC_API_KEY`. These commands apply only to the current terminal session and the programs started from it.